**Reviewing a pull request that adds the string `context-management-2025-06-27` to our Claude calls. What does it do? Is it pinning a model or an API version?**

It is a beta header value rather than a model name. On Claude Platform, beta headers give you access to experimental features and new model capabilities before they become part of the standard API.

This particular one unlocks context editing, which selectively clears content such as old tool results or earlier thinking blocks from the conversation history as it grows. Context editing is in beta on every model, so a `/v1/messages` request that uses `context_management` has to carry the header. In the pull request, check that the header and the `context_management` parameter appear together.